**Fast Decision Tree: silent events and failed mobile rejoin**

The Fast Decision Tree closes the Contact Center 5-Minute Preflight Runbook in the Zoom plugin of Anthropic's knowledge-work-plugins repository. Its last two branches cover events and rejoining in Zoom Contact Center integrations. Events that do not fire on a switch or an end indicate listeners that were not attached early enough or were removed incorrectly. A rejoin that fails on mobile indicates a deep-link/scheme configuration mismatch.